Grace is an executive assistant who thinks faster aloud than at a keyboard, and she drafts dozens of requests to Claude in desktop Outlook each day. Her company runs Claude for M365 through Microsoft Foundry. Claude's own dictation, which transcribes speech into a prompt, is not offered in that setup, because it needs direct Claude authentication. The same limit applies to other third-party platforms such as Amazon Bedrock, Google Cloud Vertex AI, or an LLM gateway: Claude for M365 doesn't send prompts directly to Anthropic there, and spoken audio is effectively a prompt. Grace has two alternatives for working by voice. She can turn to the dictation built into her operating system, or she can use the dictation feature of her Office application. Both options also hold for Excel, PowerPoint, and Word.